A release manager is two days from shipping when an automated vulnerability report from Anthropic's scanning service lands for his open-source project. A teammate wants to merge the attached fix at once, assuming that a security analyst already confirmed the finding.

That assumption is mistaken. Reports from OSS Scanner, the opt-in service that Anthropic made available on Oct 8, 2026, come straight from the model. No human reviews them, and no human triages them, that is, sorts or prioritizes them. Anthropic states both sides of this trade: scans are faster and more frequent, and a report can be wrong. The release manager can use the self-contained reproducer that comes with each report to check the finding, and treat the attached fix as what it is called, a candidate patch.